A Java application that sends a long system prompt to the Claude API and wants it cached cannot pass that prompt as a plain string. The `.system(String)` overload in the Claude Java SDK accepts only text, which leaves cache control nowhere to go. The fix is to wrap the prompt in a `TextBlockParam`, attach a `CacheControlEphemeral` to that block, and hand a list of blocks to `.systemOfTextBlockParams(...)`.

```java
TextBlockParam systemBlock = TextBlockParam.builder()
    .text(longSystemPrompt)
    .cacheControl(CacheControlEphemeral.builder().build())
    .build();

// on MessageCreateParams.builder():
.systemOfTextBlockParams(List.of(systemBlock))
```